**Q: Entry points and my embedded site both worked in testing. Now people installing from the directory see neither. What broke?**

Look at your listing type. For a directory connector in Claude, two MCP App capabilities are available only under a Verified listing: entry points (opening the app from the **Artifacts** page and pinning it to the sidebar) and embedded websites (your site in an `<iframe>` inside the app).

If your connector has a Community listing, the people who install it get neither capability. That holds even when both behaved correctly while you tested with a custom connector, so a successful custom connector test doesn't predict what Community-listing users will see. If your app depends on either feature, plan on needing a Verified listing for directory users.